Subtracting 20 from the breakpoint's block number gives the first block that is out of reach, not the last one that is checked. In a Claude Messages API request with `cache_control` on block 35, block 16 is the earliest position examined, and a stored entry at block 15 is missed by one, with no hit. The count works out this way because the marked block uses up the first of the 20 positions in Claude prompt caching's lookback window.